**Where redaction gets configured**

Hiding a value from Anthropic's request check starts with a look at your Claude Tag bundle rules, because a rule that compares a redacted value behaves differently afterward. Once that review is done, the change goes into the systemd service file that runs Claude Code's self-hosted Agent Proxy, or into its Kubernetes pod spec, followed by a restart of the proxy. What you add there is an environment variable, since each redact or strip setting is one: `SELF_HOSTED_AGENT_PROXY_REDACT_HEADERS`, `SELF_HOSTED_AGENT_PROXY_REDACT_QUERY_KEYS` or `SELF_HOSTED_AGENT_PROXY_STRIP_HEADERS`.